An opaque cursor drives paging for group lists and custom-role lists in the Admin API for Claude Enterprise. Each response includes `next_page`, and the caller sends that value back, unmodified, as the `page` parameter of the following request. A `next_page` of `null` means the last page has been reached. Member and invite lists work differently and page by ID.